`Err(CallError::Decode(error))` doesn't put the response out of reach in the Anthropic Rust SDK (beta). This error means a Claude API response failed to match its type, and its `unvalidated()` method opens the response for reading one field at a time. The result is checked with `if let Some`, and a field is then read through a method call followed by `?`, as with `id()`.

```rust
match client.messages().create(params).await {
    Ok(message) => println!("{}", message.id),
    Err(CallError::Decode(error)) => {
        if let Some(message) = error.unvalidated::<Message>() {
            println!("{}", message.id()?);
        }
    }
    Err(error) => return Err(error.into()),
}
```